**Q: My login has only the `org:admin` scope. I want to pin my Anthropic Terraform block to our default workspace. Why won't that fly?**

A login whose only scope is `org:admin` isn't tied to any workspace, including the default one. The Anthropic Terraform provider treats it as an organization-level credential, the same category as an Admin API key, and a block that uses such a credential can't set `workspace_id`. Remove the argument from that block.

The default-workspace behavior you have in mind applies to other logins. A login that isn't limited to `org:admin` acts in the workspace you picked when you signed in, and in the organization's default workspace if you didn't pick one. With that kind of login, `workspace_id` is allowed as a check.